The enum storage change in v1 of the Claude PHP SDK, released for API version `2026-10-21`, makes `with()` and setters such as `withAllowedCallers()` keep an enum case's value in place of the case. Two things stay as they were. The SDK sends the same JSON, and the objects it builds from a response do not change.